A publisher's fact-checking pipeline gives each chapter of a manuscript to its own thread in a Claude Managed Agents session. One automated test asserts that the chapter costs add up to the cost of the whole book, and it keeps failing.

The test's assumption is wrong. Each thread's own `usage` carries a per-thread `list_cost` and `active_seconds`, but those costs do not sum to the session total, for two reasons. The session figure additionally includes session running time, and every figure is rounded independently.

The session figure is the authoritative one. For the book's cost, read `list_cost` from the `session.usage` event or from the `usage` field on the session object, and remove the equality assertion. Per-thread values remain useful for seeing which chapters were expensive to check, provided the report does not present their sum as the total.